**I run Claude Code with `--bare` in scripts. My understanding is that a shell command that times out just slides into the background and keeps going. Right?**

Not since Claude Code 2.1.286. Under `--bare`, a shell command that reaches its timeout now stops instead of moving to the background. The same release changed three other things about the flag. A `--bare` session connects only the MCP servers that are named on the command line, it sends the model no system reminders, and it starts no background tasks. If a script depends on a particular MCP server while using `--bare`, that server has to be named on the command line to be connected.